Nadia maintains a large repository on a Linux dev box and wants the worktrees that Claude Desktop creates there collected in one folder of her choosing.

For an existing SSH connection, through which Claude Code runs on the remote machine, the **Worktree folder** setting controls this. In the environment selector of Desktop's **Code** tab, she hovers over the connection under **SSH** or **Other machines** and clicks the gear icon, then selects **Edit connection…** if it appears. In the **Worktree folder** field she enters a folder on the remote machine, such as `~/worktrees`, and selects **Save changes**.

Two exceptions apply. On a Windows remote machine, or when the organization restricts which folders sessions may use, Desktop keeps worktrees inside the project folder.